The CFO wants a written explanation for every number that moved a lot this month, compared both with last month and with the plan. A financial analyst has dozens of lines to cover and needs reasons grounded in what actually happened, not guesses.

Such explanations are called flux commentary, and the `variance-commentary` skill in the Fund Admin plugin for Claude writes them. It covers every P&L (profit and loss) and balance-sheet line that is over threshold. For each one it compares the current figure against the prior period and against budget, and it explains the driver from the underlying activity. The skill is intended for month-end close, so its commentary fits the analyst's deadline and gives the CFO both comparisons for each large movement.